Of the six resource files behind a community radio station's playlist assistant, the deploy preview mentions only the one that was edited. The volunteer running it wants the other five listed too, along with complete values for each field.

The preview is the plan printed by `ant apply`, the `ant` CLI command that creates and updates Claude API resources from files. Adding `--verbose`, or its short form `-v`, makes the plan show unchanged resources and full field values.

```bash
ant apply --verbose
```

To read that fuller plan with no chance of applying it, the volunteer adds `--dry-run`, which prints the plan and exits without changing resources or writing the lockfile, `claude-lock.json`:

```bash
ant apply --dry-run -v .
```

`ant apply` itself requires CLI version 1.30.0 or later.